Writing an incident runbook for a pharmacy inventory app, an engineer notes: "Halting the restock agent restarts file retention." The app runs self-hosted Claude Managed Agents on Kubernetes, and that line needs conditions attached.

The day count of `dispatcher.retentionDays` returns to zero only for a pause that the dispatcher recorded, and two details govern the recording. First, the dispatcher checks once every 5 minutes. Second, it records a pause only while `dispatcher.retentionDays` has a value above `0`. Without a record, idle time can continue to count against each session's `/workspace` volume, which stores the session's files.

The runbook also needs a version step. If the cluster isn't on the latest release, the engineer should check whether `dispatcher.retentionDays` can delete files while the agent is still paused.